**`/settings`, prompt suggestions and Bedrock in Claude Code 2.0.71**

`/settings` is an alias for the `/config` command in Claude Code, introduced in version 2.0.71. That version also put a toggle in `/config` for enabling or disabling prompt suggestions. For users on Bedrock, 2.0.71 changed the handling of the `ANTHROPIC_BEDROCK_BASE_URL` environment variable so that it is respected for token counting and for inference profile listing.